**Q: Minutes per slide for a live talk, per Claude's pptx skill?**

About 1.5 to 2 minutes per slide. That figure comes from the pptx skill in Anthropic's anthropics/skills GitHub repository, the instructions Claude loads for creating and editing PowerPoint files. The skill tells Claude to size a live deck to the talk and to leave time for questions if there will be any.

At that pace, 12 minutes of speaking corresponds to roughly 6 to 8 slides. When questions are planned, their time comes out of the slot before the slide count is worked out. The guideline applies to decks that are presented live.